A freelance copywriter has just taken on a furniture maker that wants everything to sound like one company: the website, the button labels in its ordering app, the product names and a translated brochure. She wonders whether one add-on for Claude covers that whole spread of work.

Brand Tone Skills - Automations.app is a plugin listed in the Claude marketplace on claude.com. It contains 12 independent AI agent skills, and together they cover brand tone strategy, voice and tone guides, messaging, on-brand copy, terminology, product microcopy, localization and consistency review. Her button labels fall under product microcopy, her naming questions under terminology, and the brochure under localization. To get the plugin, she opens its marketplace listing and uses the "Add to Claude" link, which opens in a new tab.